**Managing who is a member of a workspace**

Adding a member to a workspace through the Claude API beta means sending `POST` to `/v1/organizations/workspaces/{workspace_id}/members`, the Create Workspace Member operation. A `GET` on that path lists the members instead (List Workspace Members). Work on one person happens at `/v1/organizations/workspaces/{workspace_id}/members/{user_id}`, where the method decides the action: `DELETE` deletes the workspace member, `POST` updates it and `GET` retrieves it. Those three are called Delete Workspace Member, Update Workspace Member and Get Workspace Member.